**Finding out why a Claude Code plugin hook failed**

To learn why a plugin hook failed in Claude Code, start with the error output (stderr) that the hook wrote, which the transcript shows in one of two places. It comes after `hook error: Failed with non-blocking status code:`, or it sits beneath a notice of the form `<hook name> hook failed`. Compare it with the errors that have known fixes: a missing `node` command, a plugin path cut off at a space, or a missing plugin directory. When none of those match, debug logging gives you the complete stderr.